Kenji, a data analyst at a regional newspaper, wants a Python script that asks Claude to summarize reader letters. He was about to hand-write HTTP requests to the Claude API, and he wants the new project's packages kept apart from his other work.

The Anthropic Python SDK lets a short program make the call, and its package name is `anthropic`. He creates a folder, makes and activates a virtual environment (an isolated set of Python packages), and then installs the SDK into it:

```bash
mkdir claude-quickstart && cd claude-quickstart
python3 -m venv .venv && source .venv/bin/activate
pip install anthropic
```

Activating `.venv` before `pip install anthropic` puts the package in this project's environment. His script can then begin with `import anthropic` and `client = anthropic.Anthropic()`. The SDK uses his `ant auth login` sign-in automatically, or `ANTHROPIC_API_KEY` when that variable is set.